The web fetch tool on Claude Platform retrieves the full text content from a specified URL. PDFs are handled in their own way: the API returns the content as base64-encoded data and processes it like a PDF document attached directly to the request. Claude then analyzes the fetched content and responds, with optional citations.